**Q: I thought OpenTelemetry logging for Cowork and Claude Code was metadata only. Can it record what people typed, and should I use it for that?**

OpenTelemetry logging, which streams per-event telemetry to a collector you run, goes beyond metadata: it can also capture prompts and responses. Even so, Anthropic recommends the Compliance API for retrieving the content of Cowork and Claude Code sessions. The Compliance API returns retained per-session transcripts from Anthropic when you request them. Retrieving those transcripts takes a Compliance Access Key carrying the relevant scope, and the session endpoints serve Claude Enterprise data only. For session content, build on the Compliance API.